`anthropic-efs-${RoleDigest}-transcripts` is the transcripts role, one of seven IAM roles in the CloudFormation template for a customer-held Amazon S3 bucket used with Enterprise Frontier Safeguards (EFS) on Claude Platform. (`${RoleDigest}` is substituted by the template.) Through this role Anthropic writes transcripts under the bucket's `transcripts/` prefix, lists them, and permanently deletes them. The role cannot read a transcript, and its policy includes no `s3:GetObject` grant.